**Reply to a teammate: seeing what your Managed Agents session is doing**

Hi Dana,

You asked three things about your first Claude Managed Agents session, so here they are in order.

Your log of `agent.thinking` events is not broken. Extended thinking is on by default in these sessions, and those events exist to tell you that thinking is in progress. They carry no thinking content, which is why your handler finds no text to print. Use them to show a "working" state in the UI.

For watching the work itself, open the trace view in the Anthropic Console. Every session gets one, and tool calls and messages stream into it live:

```
https://platform.claude.com/workspaces/{workspace}/agents/sessions/{session_id}
```

Print that URL right after you create the session. Fill `{workspace}` with the workspace that owns your API key. The link you pasted used `default`, which is valid only for the org's Default workspace, and your key lives in our research workspace. That mismatch produced the "Session not found" page. The Console won't forward you automatically and has no session route that ignores the workspace, although the **Search workspaces** button on that page will find the session for you.

You also wondered whether to write a summarizer for long conversations. Context compaction is already built in: when the context gets near its maximum, the API automatically condenses the session history to keep the interaction going. Prompt caching is built in as well, so repeated historical tokens are cached, which reduces processing time and cost. Cache read prices vary by model, so don't put one fixed discount in your estimate.

Sam